**Q: When Claude Desktop asks me to approve a tool, I hit Cmd+Enter twice out of habit. Is that still needed? Number keys also seem hit-or-miss.**

One press is usually enough now. Claude Desktop v18.19841.1 (2026-12-01) changed approval cards so that Cmd+Enter on macOS, or Ctrl+Enter on Windows and Linux, usually no longer needs a second press. From an empty message box, that shortcut allows and Esc denies.

Number keys depend on focus: the same release made them answer a tool's approval card only while the card has keyboard focus. For third-party deployments, v18.35363.2 (2026-12-04) went further on most approval cards in Cowork, where number keys and Enter by itself stopped being shortcuts.